An operations analyst at a car dealership wants two reports from Zoom Phone: all calls across the whole account, and each salesperson's own calls. Her developer wonders whether both reports need the same OAuth scope, the permission string an app requests.

The granular scopes reference in the partner-built Zoom plugin for Claude separates the two cases. For Get account's call history and Get account's call logs, it lists only `phone:read:list_call_logs:admin` and `phone:read:list_call_logs:master`. For Get user's call history, Get user's call logs, Sync user's call history and Sync user's call logs, it lists those two plus the unsuffixed `phone:read:list_call_logs`.

So the account-wide report has to be planned around the `:admin` or `:master` form, because the plain scope is not listed for it. The per-salesperson report has all three forms listed.